**Getting Docker on a Mac for Nextflow, and confirming it runs**

Mac users who want Docker for Nextflow pipelines download Docker Desktop, available at https://docker.com/products/docker-desktop. Once Docker is in place, a single command, `docker run hello-world`, serves as the check that the installation works. Both the download location and the check are given in the Docker setup part of the installation guide for the nextflow-development skill, one of the skills in Anthropic's bio-research plugin (GitHub repository anthropics/knowledge-work-plugins).